Small chores, such as giving a session its title, seem like poor work for a large model. Hana, a freelance data engineer who uses Claude Code through a client's Microsoft Foundry resource, expected a light model to handle them and learned that her main one was doing so.

Claude Code runs background tasks like session title generation on the small/fast model, which is normally a Haiku-class model. On Microsoft Foundry, that role defaults to the primary model, because not every account has a Haiku deployment.

To move background tasks to Haiku, Hana sets `ANTHROPIC_DEFAULT_HAIKU_MODEL` to a Haiku deployment that is available in the account. If the client named the deployment after its model ID, the command is:

```bash
export ANTHROPIC_DEFAULT_HAIKU_MODEL='claude-haiku-4-5'
```

In PowerShell, the equivalent is `$env:ANTHROPIC_DEFAULT_HAIKU_MODEL = "claude-haiku-4-5"`.